A software vendor's internal cost bot posts Claude spending by project to a team channel. The developer sends only a start date. After she adds daily buckets and copies in a group breakdown from another report, the call stops working.

Two rules apply when a Usage and Cost Analytics API request groups by project or project tag (beta, header `analytics-usage-cost-2026-08-24`).

First, `ending_at`, the end of the range, is required if the request sets `time_bucket_width` or has another dimension. Another dimension means anything other than `claude_project_id`, project tags, `cost_type` and `token_type`, such as `model`. Setting `time_bucket_width=1d` triggers the requirement. The parameter is `endingAt` in Java and PHP and `EndingAt` in C# and Go.

Second, the same request can't group by `rbac_group_id` or filter with `rbac_group_ids` (`rbac_group_ids[]` in cURL). She adds `ending_at` and removes `rbac_group_id` from the grouping.